# Practice problems: predicting what a Claude eval report will show

These exercises use the report that reads `results.jsonl` rows and `.claude/hillclimb/<flow>/_state.json` in the `/claude-api build-eval` layout.

**Problem 1.** A spam-flagging eval declares precision, recall and specificity, but the runner writes `"grade": true` on every row. What appears in the table?

*Answer:* Dashes in all three metric columns. The report adapter takes per-case scores from `grade` alone, and with several quality metrics it needs a dict keyed by metric id, filled for every id on every case:

```json
{"precision": 1.0, "recall": 1.0, "specificity": 0.0}
```

**Problem 2.** The `metrics` list holds a numeric tone score, then a `kind: "binary"` valid-JSON check, then a `kind: "binary"` correctness check. Which is the headline?

*Answer:* The valid-JSON check, because the first binary entry wins. The first entry overall is used only when nothing is binary. The Summary tab, lite report, trajectory file and `--verify` would all track a near-constant format check, so correctness should be moved to the front.

**Problem 3.** A metric is labelled "Recall on non-English mail". How does the legend render it?

*Answer:* The full viewer's legend truncates it with an ellipsis. The ids and labels under `metrics` define the report's columns, and each `label` should stay within 14 characters. Use "Recall" and explain the qualifier, along with any units or definitions, in `metrics.md`.

**Problem 4.** Of 50 rows, 3 responses hit `max_tokens` and carry `"status": "truncated"`. How many rows feed the means?

*Answer:* 47, the ones whose `status` is `ok`. The report counts the 3 truncated rows and omits them from the means, so clipped answers are not marked wrong.